Lucas, a data engineer at a retail chain, is loading Claude administration events into a warehouse. He has started writing a separate parser for each kind of event and has noticed that he keeps copying the same lines.

One base parser is enough for the shared part. In the Claude Compliance API feed (`GET /v1/compliance/activities`), the activity objects for directory sync, discoverability, domains, single sign-on enforcement and routing, and Microsoft Entra tenant linking have these fields in common:

- `type`: optional, defaulting to the activity's name, such as `org_domain_verified`.
- `actor`: required, and one of `APIActor`, `UserActor`, `UnauthenticatedUserActor` or 9 more actor types.
- `id` and `created_at`: optional strings.
- `organization_id` and `organization_uuid`: optional strings that can also be null.

Lucas makes every shared column except the actor tolerate missing values. He then branches on `type` for the extras, such as `entra_tenant_id` on `org_entra_tenant_linked`.